An IT automation specialist wants Claude to work with a desktop accounting program through mouse, keyboard and screenshot actions. She expects to write one tool definition per action and pick a name for each.

The computer toolset in the Claude Messages API spares her that. It is a single entry in the `tools` array that declares the whole computer tool family, identified by its type and carrying no `name`:

```json
[
  {"type": "computer_toolset_20260801"}
]
```

From that entry, the model is served the family's tool. The family is made of members such as `left_click`, `key` and `screenshot`, all enabled by default. If she disables a member through the entry's optional `configs` field, that member is removed from the tool's schema before it reaches the model.